**Smoke-testing a new Google Cloud setup from Python**

After the setup steps for Claude Models on Google Cloud (Anthropic managed) are finished and the project and workspace variables are exported, a short greeting makes a good first test. Holders of a zero data retention (ZDR) arrangement need to confirm beforehand that it covers Claude Opus 5.6, the model used here.

```python
from anthropic import AnthropicGoogleCloud

client = AnthropicGoogleCloud()
message = client.messages.create(
    model="claude-opus-5-6",
    max_tokens=1024,
    messages=[{"role": "user", "content": "Hello, Claude"}],
)
print(message)
```

The method doing the work is `messages.create` on the beta `AnthropicGoogleCloud` client.